**My manager's plan is to optimize our Claude app for quality first and assume the spend stays roughly flat. Is that a safe assumption?**

No. An optimizer pursues exactly the objective that was registered for it. When an eval-driven hillclimb (repeated rounds of changing the app and keeping what scores better) is told to care only about quality, nothing stops it from buying points with extra spend. In one measured search, a quality-only climb raised cost per deliverable by 75%. Your own figure may differ, so measure it on your eval, but expect drift in that direction to be possible. If cost is supposed to hold or fall, register it in the objective before the first round. Reporting cost in a side column doesn't make the optimizer act on it.